**What a call ID reveals about a result's author**

The call ID ties a result event to a tool call in a Claude Managed Agents (beta) session with async tools, but it doesn't name who wrote the result. On the stream of the thread that made the call, at most one result event exists per call. Timing gives a partial answer for custom tools: a result seen before your client sent one came from elsewhere. A result seen after your send could be yours or not, and the ID can't settle it.